**Q: If nobody has configured anything for a host, does Claude Tag just reach it anyway? We're comparing Anthropic-hosted with running our own Agent Proxy.**

It doesn't, and the two setups differ in what counts as allowing a host. In an Anthropic-hosted environment, three settings can allow one: a domain entry (an allowlisted hostname), a connector (a credential with allowed websites), or the network access setting of the channel's environment. A host that none of them allows stays unreachable.

A self-hosted Agent Proxy refuses a request to any host that no domain entry or connector allows. There are a few exceptions, such as the Anthropic hosts allowed by default. If you run your own proxy, plan on a domain entry or a connector for the hosts the work needs.